**I'm reviewing connectors for our research setup. How many tools does Twelve Data expose to Claude, and which ones deal with prices and market data?**

The Twelve Data connector for Claude exposes 24 tools in total. Those concerned with prices and market data include the following nine:

- `get_price`
- `get_quote`
- `get_time_series`
- `get_technical_indicator`
- `get_earliest_timestamp`
- `get_market_state`
- `get_market_movers`
- `get_market_cap`
- `currency_conversion`

Of these nine, `currency_conversion` is the only name without the `get_` prefix. A user does not have to memorize the names, because Twelve Data's Claude marketplace listing says that requests are made in plain English and that the connector automatically selects the right endpoint and builds the parameters.